**Q: What does typing `ultrathink` in Claude Code really do now? It used to go rainbow every time, and today it stayed plain when I put it in quotes.**

Claude Code 2.1.311 (October 26, 2026) changed both the effect and the coloring. In the interactive terminal, the `ultrathink` keyword was set to run its turn at xhigh effort on Opus 5.5, Sonnet 5.5, Haiku 5.5 and Fable 5.1, when going through Anthropic's API. Typing it while Claude is already working raises the effort for the remainder of that turn.

The rainbow was restricted to places where the keyword is able to raise effort. It no longer appears when the word is quoted, as in your case, or when it's part of a file path.